**Typing "ultracode" in a Claude Code prompt without starting a workflow**

By default, Claude Code treats the word `ultracode` in a prompt as a keyword that triggers a dynamic workflow. Someone who wants to write that word as plain text can switch the trigger off. In `/config`, the row to look for is **Ultracode keyword trigger**. The settings key behind it is `workflowKeywordTriggerEnabled`, a Boolean that is `true` until you set it to `false` in a user, project, local, or managed settings file.

```json
{
  "workflowKeywordTriggerEnabled": false
}
```